L'Oréal's multi-agent analytics system has Claude as the main orchestrator of 15+ specialized agents, which work together to transform user questions into insights and visualizations. Anthropic's "The Enterprise AI Transformation Guide for Retail" explains that when an employee asks a question in natural language, Claude coordinates with semantic API agents, data retrieval systems, and specialized agents for calculations, product master data and geography master data.